`This plugin uses a source type your Claude Code version does not support` stops a plugin install and is accompanied by `Update Claude Code and try again.` The plugin's entry in its marketplace, the catalog Claude Code installs from, uses a source type that your installed version of Claude Code can't fetch. Update Claude Code, then retry the install.